**Q: When the MCP spec removes a feature, do I have to rip it out of my SDK right away? We still support older protocol revisions.**

You don't. SEP-2596 (created 2026-04-17) says that removal from the Model Context Protocol specification places no obligation on an SDK to drop the feature from releases that keep supporting an earlier revision in which it was Active or Deprecated. The SDK's own revision-support policy decides when that support ends.

Note the condition: the allowance is tied to supporting such an earlier revision. Implementations that target the next Current revision, the one from which the feature is absent, MUST NOT depend on it. SEP-2596 is a Final historical record, so verify against the current MCP specification and changelog.